**I'd have guessed the CEO of Montgomery County Food Bank would point to the overtime savings as Claude's biggest effect. Is that what he said?**

He pointed elsewhere. In Anthropic's case study, President and CEO Scott Burns said the largest effect so far was work the team would not have attempted before. His example was benchmarking Montgomery County Food Bank against peer food banks using Form 990 filings, the financial statements that nonprofits publish. That comparison would otherwise have required a consulting firm. "We're doing things we wouldn't have done but for Claude," Burns said. The overtime reduction appears in the case study as part of the clearest measure so far, which is a separate claim from Burns's view of the largest effect.